**Making the wait tool available again, with and without a thread**

After a mid-conversation removal of the wait tool, a Claude Messages API request with running or late results fails until the tool returns. Threads restore it through the continue request that delivers the result. Conversations without a thread append a `system` message after the final `user` message and resend it in `messages` on subsequent requests. The wait tool's entry in `tools` has to be preserved, because the restoring block can only refer to it. That block is a `tool_addition`:

```json
{
  "role": "system",
  "content": [
    {
      "type": "tool_addition",
      "tool": { "type": "tool_reference", "name": "wait" }
    }
  ]
}
```